**`multiagent_20261001` with inline agents disabled everywhere**

`multiagent_20261001`, the `multiagent` type below, can confine a Claude Managed Agents (beta) agent to a fixed set of helpers. Inline (unsaved) agents are off under both settings. The agent delegates to `agent_01J8XkN5uT3vHpLqRfWdY2` and to copies of itself, and its workflows use version 2 of `agent_01Lm4cV8yQ2tNs7XbKdR5h`. Amazon Bedrock doesn't accept this type.

```json
{
  "multiagent": {
    "type": "multiagent_20261001",
    "subagents": {
      "type": "enabled",
      "inline_agents": { "type": "disabled" },
      "predefined_agents": ["agent_01J8XkN5uT3vHpLqRfWdY2", { "type": "self" }]
    },
    "workflows": {
      "type": "enabled",
      "inline_agents": { "type": "disabled" },
      "predefined_agents": [
        { "type": "agent", "id": "agent_01Lm4cV8yQ2tNs7XbKdR5h", "version": 2 }
      ]
    }
  }
}
```